Claude Cowork's analysis of engineering bottlenecks at Zapier produced an interactive dashboard with a quantified breakdown of inefficiencies, according to AI Automation Engineer Larisa Cavallaro. The dashboard included team-by-team efficiency analyses, cross-functional friction points, and hidden productivity drains that Zapier had not surfaced on its own. Cavallaro contrasted this with most AI chat tools, where a user would query Slack, then query Databricks, and then manually stitch the results together. Cowork, she said, can do all of that in a single pass.